After a bulk run, a recipe site's developer paired line one of the output with recipe one, line two with recipe two, and so on. The lasagna page ended up with a smoothie's summary.

Position is the wrong key. In the beta Message Batches API on Claude Platform, the batch object's `results_url` points to a `.jsonl` file containing the results of the batch's requests, and those results are not guaranteed to be in the same order as the requests. The `custom_id` field is what matches a result to its request. The developer assigns it to each entry sent to `POST /v1/messages/batches`; it must be unique within the batch and match `^[a-zA-Z0-9_-]{1,64}$`, so a value such as `recipe-1042` works. The `results_url` is specified only once processing ends and is null before that. A filled value looks like `https://api.anthropic.com/v1/messages/batches/msgbatch_013Zva2CMHLNnXjNJJKqJ2EF/results`.